**Version timeline: what a repository's `env` can do in Claude Code**

Project settings (`.claude/settings.json`) and local settings (`.claude/settings.local.json`) can carry an `env` block of environment variables. Its reach has changed across Claude Code versions, so an older configuration may behave differently after an upgrade.

**v2.1.246 and later.** Moving a session with `/cd` brings in the destination directory's project and local `env` values. They're layered on top of the values from the directory you left.

**Before v2.1.251.** These two files could still set the variables that choose where Claude Code writes its files, except `HOME` and `XDG_CONFIG_HOME`. They could also set the variables that export session content. Both abilities are gone from v2.1.251. The session-content group is `OTEL_LOG_RAW_API_BODIES` plus the detailed beta tracing pair, `ENABLE_BETA_TRACING_DETAILED` and `BETA_TRACING_ENDPOINT`, and Claude Code now drops all three from project and local settings.

**Before v2.1.290.** The dialog timer variables and `CLAUDE_CODE_DISABLE_ATTACHMENTS` were settable from a repository as well. They no longer are.

**Current interface restrictions.** Project and local settings can't set any of these:

| Variable | Purpose |
| :- | :- |
| `CLAUDE_CODE_USER_DIALOG_TIMEOUT_MS` | Sets the timer on an unanswered dialog |
| `CLAUDE_CODE_DISABLE_ATTACHMENTS` | Turns off attachment processing |
| `CLAUDE_CODE_DISABLE_FILE_MENTIONS` | Stops expansion of `@` mentions of files and directories |
| `CLAUDE_AX_SCREEN_READER` | Screen reader mode |
| Other names starting with `CLAUDE_AX_` | For example, `CLAUDE_AX_STARTUP_QUIET_MS` |

Anyone who relied on a repository file for one of these variables should set it in the shell, in user settings (`~/.claude/settings.json`), or in managed settings.